Something looks off to Kwame, a support engineer. His Claude Managed Agents agent has a custom tool called `ticket_search`, but the list of tools whose links the agent may fetch spells it `Ticket_Search`. He wonders whether the two spellings count as the same tool.

They do not. In the Anthropic Terraform provider's `anthropic_beta_agent` data source (the provider is in public beta), the web_fetch tool's `url_sources` block sits under `tools.agent_toolset_20260401.configs`. Its `client_tool_results` and `server_tool_results` blocks each have `except.tools` and `only.tools` lists. Every entry in those lists has a single read-only String attribute, `name`, which is the name of the tool.

That `name` is compared exactly, so upper and lower case letters are different. `Ticket_Search` therefore does not match `ticket_search`. When Kwame checks an entry against his agent's tools, he has to compare the capitalization letter by letter.